On a Linux host, reach for Docker Compose; on Kubernetes, reach for Helm. Either tool deploys a few containers from Anthropic's published images so that claude.ai can reach private Model Context Protocol (MCP) servers. Each such deployment counts as one install and typically has three parts: a proxy (`mcp-proxy`), a setup component (`setup`) and a tunnel client (`tunnel-client`). Collectively they are the Claude Enterprise MCP tunnel stack.